Keys or passwords typed into the code of a Claude Science analysis can reach Team or Enterprise teammates once the chat is shared with them. The same goes for attachments: anyone in the organization who continues the shared chat holds on to a copy of the messages and files, so consider what you attached as handed over. The place where teammates may see data file names and the code Claude ran is the **Details** of a result.